**How to make an MCP server's authorization discoverable**

An HTTP-based Model Context Protocol (MCP) server that uses OAuth authorization (MCP version 2026-07-28) has to tell clients where tokens come from. It does this with a 401 challenge and a Protected Resource Metadata (PRM) document, defined in RFC 9728.

1. **Challenge requests that lack a valid token.** Respond with `401 Unauthorized`. The `WWW-Authenticate` header can point to the PRM document, and it should name the scopes that the resource needs.

```http
HTTP/1.1 401 Unauthorized
WWW-Authenticate: Bearer resource_metadata="https://your-server.com/.well-known/oauth-protected-resource/mcp",
                         scope="mcp:tools"
```

2. **Make the PRM document findable.** You must either include the `resource_metadata` pointer in the header or serve the document at a well-known URI. Doing both is allowed. Without the pointer, a client looks first at `/.well-known/oauth-protected-resource` followed by the path of the MCP endpoint, and then at the same URL without the path. For an endpoint at `/mcp`, the first attempt is `/.well-known/oauth-protected-resource/mcp`.

3. **List the trusted authorization servers.** Clients read the document to learn which authorization servers your MCP server trusts, and `authorization_servers` must hold at least one entry.

```json
{
  "resource": "https://your-server.com/mcp",
  "authorization_servers": ["https://auth.your-server.com"],
  "scopes_supported": ["mcp:tools"]
}
```

4. **Set `resource` to the exact URL that clients connect to.** This field identifies your MCP server. Under RFC 9728 Section 3.3, clients must not use a document whose `resource` doesn't match, so a server reached at `https://your-server.com/mcp` should publish that URL and no shortened form of it.